Before leaving for dinner, Noor hit her plan's cap in the middle of a refactor and let Claude Code wait so it could pick the work up by itself. During the wait she switched from her personal login to her work login. When she came back, the task had not resumed and a notice was on the screen.

The option she relied on is "Continue automatically at usage limit", and it did what it was designed to do. Claude Code 2.1.326, released November 16, 2026, changed it to stop with a notice, sending nothing, when your login changes or ends during the wait. Nothing went out under the second login. If Noor wants the automatic continuation to go ahead, she needs to keep the same login active for the whole wait; otherwise she resumes the work herself after reading the notice.